A server URL that seems to have a secret in it is not accepted when you add a claude.ai connector, meaning a remote MCP server attached to your account, from the Claude Code terminal. You have two options: retry with the secret removed from the address, or follow the printed instructions and use the page at claude.ai/customize/connectors. The command that behaves this way is `claude mcp add --web`, and it halts after printing `That address looks like it has a secret`.